**Quick curl to pull a skill version straight from api.anthropic.com?**

This command calls the Claude API's Get Skill Version endpoint:

```bash
curl https://api.anthropic.com/v1/skills/$SKILL_ID/versions/$VERSION \
    -H 'anthropic-version: 2026-10-21' \
    -H "Authorization: Bearer $ANTHROPIC_API_KEY"
```

Set `SKILL_ID` to the skill's unique identifier. `VERSION` takes a version ID, or `latest` for the most recent version; requests carrying the `skills-2025-10-02` beta header use a Unix epoch timestamp instead. Your key goes in `ANTHROPIC_API_KEY` and is sent as a bearer token in the `Authorization` header, while `anthropic-version` is set to `2026-10-21`. A 200 response holds a `SkillVersion` object.